**Q: I drafted a Claude tool with `name`, `description` and `parameters`, going from memory. Is that what the support chatbot example uses?**

Two of the three match. In the Python chatbot from Anthropic's customer support agent guide, an entry in the `tools` list passed to `messages.create` has the keys `name`, `description` and `input_schema`. The argument definitions go under `input_schema`. This is the guide's quote tool, shortened to one of its five properties:

```python
TOOLS = [
    {
        "name": "get_quote",
        "description": "Calculate the insurance quote based on user input. Returned value is per month premium.",
        "input_schema": {
            "type": "object",
            "properties": {
                "make": {"type": "string", "description": "The make of the vehicle."},
            },
            "required": ["make"],
        },
    }
]
```

The request then includes the list as `tools=TOOLS`. The description states both what the tool does and what its return value means.